**Argument order for updating workspace limits in Python**

*Listing workspace rate limits with the Anthropic Python SDK takes the workspace ID first. Is updating the same? I want to raise one limit and drop another in one go.*

The order differs. In `client.organization.workspaces.rate_limits.update`, the positional argument is the rate limit ID (`rlt_...`), which identifies the group, and `workspace_id` is a keyword argument. This Rate Limits API call requires Admin API credentials:

```python
import anthropic

client = anthropic.Anthropic()

entry = client.organization.workspaces.rate_limits.update(
    "rlt_01NwFawrTvAijwqn8AjKVBPS",
    workspace_id="wrkspc_01JwQvzr7rXLA5AGx3HKfFUJ",
    limits=[
        {"type": "requests_per_minute", "value": 2000},
        {"type": "input_tokens_per_minute", "value": None},
    ],
)
```

The first item sets requests per minute to 2,000. The second passes `None`, clearing the input-tokens-per-minute override so the organization's value is inherited again. Substitute IDs from your own organization.